**Why a Python 3.9 environment stays on the 0.x Claude SDK**

A developer on Python 3.9 who installs Anthropic's Python SDK and finds a 0.x version instead of 1.x is seeing expected behavior. The 1.x line of the `anthropic` package needs at least Python 3.10, so on the older interpreter `pip` settles on the final 0.x release. Existing code written for 0.x keeps working in that environment. The breaking changes of 1.x only come into play once the project has switched to a newer Python version.